Every week Adaeze, an analyst who codes for a property management company, retypes figures from PDF inspection reports and describes photos in words before sending them to Claude on Amazon Bedrock. She also wants answers that point back to the report they came from.

The "Features of Claude" module in the Claude Academy course "Claude with Amazon Bedrock" has lessons on these topics. It covers extended thinking, image support, PDF support, citations, prompt caching and the rules of prompt caching, in that order, followed by a quiz on features of Claude. Adaeze's photos match the "Image support" lesson, her reports match "PDF support", and her wish for references matches "Citations". The module comes directly after the Retrieval Augmented Generation quiz in the course, which is hosted at academy.claude.com.